**Going by the name, I'd guess an `environment_variable` credential in Claude Managed Agents is another flavor of MCP auth. Right?**

It is a separate kind. Vaults in Managed Agents (beta) store credentials that Anthropic manages on your behalf, and they hold two families. One family is MCP credentials: OAuth with auto-refresh, or static bearer tokens. The other is `environment_variable` credentials, which are substituted into outbound requests at egress, meaning the point where a request leaves on its way out. Both families are stored the same way, as individual secrets inside a vault, created with `POST /v1/vaults/{vault_id}/credentials`. They also reach a session the same way: you attach the vault by including its ID in the session's `vault_ids`.